**Q: Our admin is out until next week and Claude for Outlook is stuck on "Connect your mailbox". I assume it's useless until she's back?**

You can use it now. Select "Continue without mailbox access" on the setup screen, and Claude works on the email you have open. The same option appears when the screen says "Couldn't connect to Microsoft Graph".

Three features stay off until the mailbox connection works: triage, search, and free/busy lookups. These are the ones that look beyond the open email.

Skipping the step from "Connect your mailbox" is not final. To connect later, look at the message box in the Claude pane and find the row with the + button. The warning button in that row offers "Connect" and "Copy link".